To see the name, description, instructions and timestamps of an organization's Claude Tag Bundles, which are named sets of access attached in Slack, list them with the Claude Tag API (beta, Claude Enterprise only). Results are ordered newest first and split into pages. Those values arrive as `display_name`, `description`, `instructions`, `created_at` and `updated_at`, along with `id` and `type`, inside the `data` array that sits next to `next_page`. One item looks like this:

```json
{
  "type": "bundle",
  "id": "capp_011CZkZjLP1cWxj5EtMmdgbq",
  "display_name": "Support tools",
  "description": "Issue tracker and the support runbooks repository.",
  "instructions": "Check the support runbooks before you answer a customer question.",
  "created_at": "2026-09-12T08:15:30Z",
  "updated_at": "2026-09-30T13:02:47Z"
}
```